# Worked Example: An Uploaded Texas History Lesson

Suppose a teacher uploads a history lesson and asks for tiered versions. The lesson cites a standard whose code follows the TEKS 113.xx pattern, and the teacher says nothing about the state or about how much practice the class has with documents. This is how the social studies instructions of Anthropic's `k12-lesson-differentiation` skill direct Claude through the case.

**Reading the upload.** The file comes first. Claude confirms the grade level, the subject (history, out of history, civics, geography and economics), the standard, the learning objective and the lesson structure.

**Inferring the state.** A TEKS 113.xx code identifies Texas, so the state is stored and the teacher is not asked. A California HSS/CCSS code would have meant California, and an MA Curriculum Framework code Massachusetts.

**Grounding in standards.** If the Learning Commons Knowledge Graph is connected, Claude consults the Social Studies section of `references/learning-commons-kg.md`. If it is not, Claude proceeds from best knowledge, and the teacher plan carries the disclaimer footer.

**Making the word bank.** The skill regards content vocabulary as the primary gate to a lesson's sources and tasks. Claude pulls 4–6 key terms out of the lesson's own source material.

**Picking the below-level scaffold.** The teacher has not confirmed that sourcing (asking who produced a document, why, and under what conditions) is established practice. The default therefore applies: a guided annotation frame, either SOAPS (Source, Occasion, Audience, Purpose, Subject) or HAPP (Historical context, Audience, Purpose, Point of view). Had the teacher confirmed it, the scaffold would move toward contextualization support. For a lesson aimed at corroboration, sourcing and contextualization together would form the prerequisite baseline.